After a merger, Hugo's company has several Slack workspaces, and he needs to know which ones are ready for Claude. List Slack Workspaces in the Claude Tag beta API gives him the overview:

```
GET /v1/organizations/claude_tag/slack_workspaces
```

It lists the set-up Slack workspaces that the organization owns, newest first by `created_at`. To check a single one, Hugo passes `slack_workspace_id` with the workspace's Slack identifier. The `data` field then holds that workspace, or is empty when it is not set up.

One case answers differently. A workspace of a Slack Enterprise Grid that the organization has connected returns 404 until it is set up. Hugo's script therefore handles both an empty `data` and a 404.